**Q: Suppose Anthropic's safety systems flag one of our requests on an Azure-hosted Claude deployment in Microsoft Foundry. Does the content get shipped off to Anthropic's servers?**

The content is stored on Azure. For deployments with the Hosted on Azure option, Anthropic processes prompts and completions on Azure infrastructure and stores retained content there too. Retained content includes anything that Anthropic's safety systems flag for Anthropic to review.

Some related data does sit elsewhere. Operational data, meaning data that contains no prompts or completions, is stored on Anthropic's systems outside Azure. Safety classifier scores are one example, along with identifiers and usage and billing data. In your scenario, then, the flagged content is kept on Azure infrastructure, while a classifier score is stored on Anthropic's systems.